**Is "scheduled deployment" just another word for publishing my Claude agent? I keep seeing the term and can't tell what it does.**

It means something more specific. In Claude Managed Agents (beta), a scheduled deployment lets an agent start sessions autonomously according to a cron schedule, so recurring tasks get done on a predictable cadence without you opening each session. A weekly compliance scan is a typical case: you set the schedule once, and the agent begins a session each time it fires. Deployments are handled through the Deployments API, which belongs to the Claude API. You use it to create a deployment, manage it afterward, and look through its run history.